**Choosing credentials for big uploads and downloads with Claude**

Twenty minutes can pass between a tool call and the moment a large upload from Claude reaches your MCP server. If the transfer relies on that call's token and your server may reject the token by then, give Claude a URL with its own authorization, such as a short-lived signature. Do that for any large download as well, because a download that uses the call's token is a single `GET` that Claude doesn't resume. In the experimental `io.modelcontextprotocol/files` extension, that means setting the file target's `credentials` field to `"omit"` instead of `"include"`.